The headline number of an eval-driven cost-reduction search for a Claude app is the result of the final joint confirm. That run re-samples effort around the chosen point at n>=3 and tests the full (model, prompt, effort) configuration, on held-out cases if any exist. Three adoption gates are registered before it fires: a quality band around the incumbent's score, a cost margin the candidate must beat, and a mechanism check that the predicted cause of the saving shows up in the measurements.